After a quick edit to the header of his changelog instructions, a mobile developer notices something odd. Typing `/changelog` in Claude Code still runs the procedure, yet Claude never starts it on its own anymore, even for requests that echo the description word for word.

That pattern fits malformed frontmatter, the YAML metadata of a skill's `SKILL.md` file. When the YAML is malformed, Claude Code loads the skill body with empty metadata. Direct invocation with `/skill-name` therefore keeps working, but Claude can't match requests against the `description`, because it was never loaded.

To see what broke, he runs Claude Code with `--debug`, which shows the parse error:

```bash
claude --debug
```

He then corrects the YAML in the `changelog` skill's `SKILL.md`.